**Q: How do I hand back nicely formatted text and machine-readable data from one tool call? Python MCP SDK.**

Build a `CallToolResult` with both fields filled in. The readable text goes into a `TextContent` inside `content`, and the dumped Pydantic model goes into `structured_content`:

```python
return CallToolResult(
    content=[TextContent(type="text", text="\n---\n".join(format_period(period) for period in forecast.periods))],
    structured_content=forecast.model_dump(mode="json"),
)
```

Here `forecast` is an instance of `Forecast`, the Pydantic model that describes the tool's output, and `format_period` is a helper that turns one forecast period into a few lines of text. If the tool returned the model alone, the SDK would send the model's JSON as the text, so `CallToolResult` is how you get hand-formatted text alongside the structured data. The pattern comes from the Model Context Protocol (MCP) weather server tutorial, which requires Python MCP SDK 2.4.0 or higher.